Two kinds of question come up for a coding agent working with UI theme designer. Some ask how to do something in UI theme designer on BTP, or what one of its concepts means. Others concern the SAP Design System and SAP Fiori design tokens. Each kind is answered by its own skill, and both skills are bundled in UI Theme Designer, a plugin in the Claude plugin marketplace.